Attachment paths still matter when an eval hill-climbing report displays no images, PDFs or HTML. In the claude-api skill's workflow for improving a Claude app, a report may offer only links to trace files, and then both the human reviewer and the transcript-reading analyzer follow each `ref` to open the artifact themselves. That link-only version is the lite report. Since the full viewer uses the same field, paths are written from the flow root in both cases:

```json
"attachments":[{"kind":"html","ref":"v2/out/case_3.html"}]
```